A newly hired grant writer at a nonprofit wants Claude to follow set methods in its work. He asks whether he has to create everything himself, or whether anything is ready to use already.

Agent Skills, reusable capabilities built from files and folders, come from three places. First, Claude comes with built-in skills for common workflows, which Anthropic describes as handling the essentials every team needs. Second, an organization can add its own procedures as skills, packaging its knowledge so that, in Anthropic's words, "everyone gets consistent results." Third, an individual can build skills from scratch for how they personally work.

The grant writer can start with what is built in, add the nonprofit's proposal procedure as a shared skill, and later create a personal one for his own drafting habits.